A founder who chooses a run time between 1 and 3am gets a warning about the DST (daylight saving time) window, and founders who choose other times do not. Whatever the schedule, its cron line and timezone go into the build sheet exactly as given. The scheduled deployment itself waits until an ad-hoc session has passed the grading rubric, which makes it the last thing created even for work meant to run on a clock. These are cadence rules of Anthropic's launch-your-agent skill for Claude Managed Agents.